While reviewing the code for a grocery app's assistant, a platform engineer wants to find out which instructions stay fixed from one request to the next and which are assembled fresh each time. The assistant is the shopping agent from Anthropic's repository anthropics/commerce-agents.

The module to open is `prompt.py` in the `shopping_agent` package, under `shopping-agent/core`. It splits the prompt in two. `build_static_system` produces the part that is cached. `build_dynamic_context` produces the part that is built per request, and that part is fenced. The package's `storefront_data` fence is held with the extraction prompt in `fencing.py` and `memory.py`.

Since `prompt.py` belongs to the core package, the split is shared by the agent's Messages API, Claude Agent SDK and Managed Agents paths.